After setting up a local server, a data analyst keeps asking Claude test questions just to guess whether the connection took hold. The answers leave her unsure.

Claude Desktop shows this directly. To see which MCP (Model Context Protocol) servers are connected, she clicks the "+" button at the bottom of the chat box and selects "Connectors". The list displays the connected MCP servers together with the tools each one provides. There is a second place to look as well: Developer settings, found under Desktop app, show the connection status of MCP servers and let her read their logs. The logs are the place to turn when a server is missing from the Connectors list.